Before every change, Marco's automation copies all of a Slack channel's Claude Tag settings and sends the whole set back, because he fears that omitted values will be wiped. He also has no way to make a channel drop its own value and go back to the inherited one.

The beta Update Slack Channel endpoint of the Claude API, `POST /v1/organizations/claude_tag/slack_channels/{id}`, handles both cases through its partial update. Within the `settings` body parameter, omission and null mean different things:

- A setting left out of the request is unchanged.
- A setting sent as null is cleared, so the channel inherits it.

Marco can therefore send only the settings that he wants to change, and send null for any setting that the channel should inherit. His serializer must not fill unused fields with null, since that would clear settings he meant to keep.